Tomas restores furniture in a quiet workshop. With a brush in one hand and a rag in the other, he wants to ask Claude about finishes without touching his phone each time he has something to say.

Claude's voice mode, a beta feature on all plans, offers two ways to talk: hands-free mode and push-to-talk mode. Hands-free mode suits Tomas, and because it is the default, he has nothing to change. Claude listens continuously and responds to natural pauses in his speech, so he starts voice mode, begins talking, and gets a response when he finishes a thought.

Hands-free mode works best in quiet environments, which describes his workshop most days. When a sander is running or visitors are chatting nearby, push-to-talk mode, where he holds a button while speaking, is the more reliable option.